**Questions and answers: working a Pylon support queue from Claude**

*What is the Pylon integration for?*
Its Claude Marketplace listing on claude.com presents it as a way to search and manage Pylon support issues. Pylon is a customer support platform, and the integration opens that platform to someone working in Claude so that customer issues can be searched, managed, and resolved from there.

*What benefit does the listing claim?*
The listing's own words are: "Stay on top of your support queue while connecting Claude's insights to real customer conversations."

*Which tools apply when the job concerns a support issue?*
Five of the integration's tools (the named operations it provides to Claude) deal with issues. The search tool is `search_issues`, and the two retrieval tools are `get_issue` and `get_issue_messages`. The remaining pair, `create_issue` and `update_issue`, carry the verbs for creating and updating.

*What if the job concerns an account instead?*
Three tools cover accounts. They are `search_accounts`, `get_account` and `update_account`, one each for searching, retrieving and updating.

*Can the integration retrieve contacts or users?*
Yes. Contacts are retrieved with `get_contact` and users with `get_user`. These two are the only listed tools that name those record types.

*How do the groups add up?*
Five issue tools, three account tools, one contact tool and one user tool make ten in total.